Two developers share a booking service that runs as one process. Farah wrote the newer modules and imports the TypeScript Agent SDK from `@anthropic-ai/claude-agent-sdk/core`. Her colleague's older modules still import from `@anthropic-ai/claude-agent-sdk`. They plan to leave it mixed and migrate file by file over several releases.

That plan should change. The root entry and the `/core` entry are separate bundles. Loading both gives the process two copies of the Agent SDK's classes and state, so a given process should import from one or the other, not both.

To choose, they look at what the service needs. The `/core` entry suits an application that bundles the SDK with its own dependencies, and it requires SDK v0.3.282 or later. The root entry is the one to use when the code needs an export that `/core` excludes, such as `getSessionMessages()` or `InMemorySessionStore`. They then convert every import in one change.